**A package-private field I added to my response class never shows up in the structured outputs schema. Bug in the Claude Java SDK?**

It's the default rule, not a bug. Structured outputs constrain Claude's response to a JSON schema, and when the Claude Java SDK derives that schema from a class, visibility decides what gets in. `public` fields and `public` getter methods become properties. Fields and getters that aren't `public` are left out.

```java
static class Shipment {
    public String trackingCode; // in the schema
    String warehouse;           // not public, excluded
}
```

You can make `warehouse` public, give it a `public` getter, or override the default with Jackson annotations. `@JsonProperty` includes a non-`public` field or getter, and `@JsonIgnore` excludes a `public` one.